# Incident review: activation blocked by an AWS organization policy

**Context.** In this illustrative incident, a platform team was activating an Amazon S3 bucket as External Storage, the Admin API's term for customer-owned storage under Enterprise Frontier Safeguards (beta).

**Symptom.** The activate request came back as a 400 error whose `error.details.error_code` was `storage_verification_failed`. The team read `error.details.failed_checks`, where each problem is an object made of `check`, `role`, and `message`. The first `message` began with "Anthropic could not assume the verify role".

**Investigation.** That message has three suspects, examined in a set order:

1. *Role names.* A new bucket fails this check if its IAM roles have fixed names such as `anthropic-efs-ingest`. The remedy would have been to delete the External Storage, register a new bucket name, and use Anthropic's setup file. The team's roles had no fixed names.
2. *Origin of the setup.* The team confirmed that it had built everything from Anthropic's setup file.
3. *AWS organization policy.* Only this suspect remained.

**Evidence.** AWS CloudTrail records Anthropic's role calls in the customer's account, so the team opened **Event history**. The first search used the wrong region, and **Event history** displays a single region at a time. The records are in `us-east-2`, where they last 90 days without any setup.

Many refusals there are normal: **Test setup** and the daily check send requests with a missing or wrong external ID or source identity (the value naming the kind of work), and roles must reject those. One refused request, however, had the team's external ID and a source identity that the role accepts. Such a refusal is unexpected and can point to an organization policy blocking Anthropic.

**Resolution.** The policy proved to be the cause. The team fixed it along with every other entry in `failed_checks`, then called activate again.